**Phrases that call up a diligence checklist**

A private equity user who types "what do we still need", "data room review", "diligence request list", "due diligence tracker" or "dd checklist" is using one of five phrases listed as triggers for a particular skill. Those phrases match the moments the skill is built for, which are starting diligence on a target, putting a data room review in order and keeping track of items still outstanding. The skill is dd-checklist, published in the private-equity vertical plugin of Anthropic's anthropics/financial-services repository on GitHub.